**Before a coding agent can consult a stronger model over the Messages API**

Picture a coding agent whose fast executor model should get a plan from a more capable advisor model during a long task. Claude Platform provides this through the advisor tool, and since the Messages API offers that tool in beta, the developer has to opt in with a beta header. The required one is `advisor-tool-2026-03-01`, sent on the request that also lists the tool of type `advisor_20260301`.